# Questions about merging in Claude Code managed settings

**How do I get server-managed settings, an MDM policy and a managed settings file to apply together?**
Put `"managedSourcesBehavior": "merge"` in whichever source you deploy ranks highest. Machines that get no server-managed settings need it in their MDM profile too. The key needs Claude Code v2.1.242 or later.

**When is that unsafe?**
It is unsafe wherever developers can create or edit an MDM policy or managed settings file on their own machines. Merging pulls a lower source's list entries into the policy, and those include hooks and `permissions.allow` rules.

**How can I tell what merged?**
Run `/status` in the Claude Code CLI in a terminal and look at `Setting sources`, which lists the sources that were combined on that machine.

**Does a policy helper change the picture?**
It does. A `policyHelper` is a program named by an MDM policy or managed settings file, which Claude Code executes at startup to compute managed settings. When the selected source configures one and it outputs a `managedSettings` object, the session uses that object alone as its managed settings. Even keys normally read from every admin source come from it, save a few exceptions.

**Is merging with a host application the same thing?**
No. Settings passed in by an application that launches Claude Code are parent settings, and a different key, `parentSettingsBehavior`, governs them. In a Claude Desktop Code tab session where a gateway's `code` settings apply, they merge with the admin policy by default. A `policyHelper` can switch parent merging off.